Recommended `max_tokens` values for an on-demand compaction request, which asks the Claude API for a server-written summary under the beta `compact-2026-09-04`:

| Case | `max_tokens` |
|---|---|
| General minimum | 16,000 or more |
| Streamed, `xhigh` effort | 64,000 |
| Streamed, `max` effort | the model's output limit |

These sizes guard against a cut-off summary, which comes back as a 200 with empty `content`, no `compaction` block and `stop_reason: "max_tokens"`.